Why might Claude Haiku 5.5 or Claude Sonnet 5.5 skip a user's mid-task comment that a harness relayed as a system message? Their training against prompt injection through tool results means a system message arriving right after tool output can be taken for untrusted text and disregarded. The comment should instead go inside the `user` message that returns the tool results, following the final `tool_result`, as a `text` block.

```text
assistant: tool_use
user:      tool_result, then text "Check the tests folder too."
```